Hana tests accessibility for a web agency and works entirely by keyboard. A Claude Code mod has drawn a pane containing buttons, a text box and a dropdown, and she needs to move among them and get back to the prompt.

The keys match those of the band above the prompt, the shared strip where mods draw controls. Claude Code's `Pane` keybinding context, active while a mod's pane has focus, binds four keys to the above-prompt actions: Tab runs `abovePrompt:next`, Shift+Tab runs `abovePrompt:previous`, Enter runs `abovePrompt:press`, and Escape runs `abovePrompt:leave`, which returns focus to the prompt.

One detail matters if Hana customizes `~/.claude/keybindings.json`. A pane's input fields use the `AbovePromptInput` context and its selects use the `AbovePromptSelect` context. To change how a key behaves inside the text box or the dropdown, she writes her binding block for one of those two contexts.